**Sequence of events: two requests, one assistant turn on the Claude API**

This timeline follows a turn in which `claude-opus-5-6` calls `web_fetch` (a server tool that the API runs) and `run_command` (a user-defined client tool that your code runs) in one group of parallel calls.

**Step 1. The API returns early.** It leaves `web_fetch` unrun so that your tool can go first. The response has `stop_reason: "tool_use"`, and its `content` holds a text block and these two calls:

```json
[
  {"type": "server_tool_use", "id": "srvtoolu_01HxbWnMRmbWyMfUtJKC45rA",
   "name": "web_fetch", "input": {"url": "https://example.com/article"}},
  {"type": "tool_use", "id": "toolu_01PjgRJLbXrXEMZwDNYLnBqk",
   "name": "run_command", "input": {"command": "uname -a"}}
]
```

The `srvtoolu_` prefix identifies the server call. Its result block would normally be visible after it, but the simultaneous client call means that this response shows none.

**Step 2. Your code runs `uname -a`** and sends a user message made of `tool_result` blocks and nothing else, one per client `tool_use` block. The server call gets no entry.

```json
{
  "role": "user",
  "content": [
    {"type": "tool_result", "tool_use_id": "toolu_01PjgRJLbXrXEMZwDNYLnBqk",
     "content": "Linux demo-host 6.8.0-52-generic x86_64 GNU/Linux"}
  ]
}
```

**Step 3. The API resumes the open turn.** It attaches your result to that assistant turn, executes the deferred `web_fetch` and lets Claude proceed.

**Step 4. The second response arrives.** Because Claude called `web_fetch` directly, the content begins with `web_fetch_tool_result`, whose `tool_use_id` is `srvtoolu_01HxbWnMRmbWyMfUtJKC45rA`. That field links call and result, as it does for `web_search_tool_result` with web search. Newly generated content follows, along with a new `stop_reason`.